**Entry format for web_search domain lists**

Entries in `allowed_domains` and `blocked_domains`, the host filters of the web_search tool config in Claude Managed Agents (beta, header `managed-agents-2026-04-01`), are plain hostnames like "docs.example.com". A scheme or a port is not allowed, but an optional path suffix is accepted. Each list is capped at 64 entries. Sending an empty list gets the request rejected, so a config that needs no filter should omit the field altogether.

```json
{
  "name": "web_search",
  "allowed_domains": ["docs.example.com", "example.com/blog"]
}
```